**Cut off after barely using it**

Mei, a QA engineer, used Claude Code lightly all month and was still blocked one morning. Colleagues in another department were working normally. Her terminal said:

```text
You've hit your team's shared budget · ask your admin to raise it at https://claude.ai/admin-settings/usage
```

This is one of Claude Code's spend limit messages, shown when a request needed usage credits and those credits reached a limit. The `team's shared budget` wording refers to a pooled budget that an admin assigned to a group Mei belongs to. Her individual cap would be worded `your individual spend limit` instead.

The message doesn't name the group, so she can't learn it from the error text. The fix is to ask her admin to raise the budget at https://claude.ai/admin-settings/usage. On Team and Enterprise, running `/usage-credits` sends that request to the admin.